A developer maintaining a bug-triage bot for an open-source project gets an odd result from one run. Her logs hold only scattered print statements, and she would like a link that opens that particular run in a browser.

Each Claude Managed Agents session has a trace on platform.claude.com, at a URL built from the session's ID. After `client.beta.sessions.create` returns a `session` in the TypeScript SDK, she can print the link:

```typescript
console.log(`Trace: https://platform.claude.com/workspaces/default/agents/sessions/${session.id}`);
```

The word `default` in that path refers to the Default workspace, and it is correct when her API key belongs there. If the key is in a different workspace, she must replace `default` with that workspace's ID. Logging this line each time a session starts puts a trace link in her logs for every triage run.